Anthropic Sandbox Runtime (`srt`) forces network traffic through its host proxies in a different way on each platform. On Linux it removes the sandboxed process's network namespace entirely, so all traffic must go through proxies on the host that listen on Unix domain sockets bind-mounted into the sandbox. On macOS the Seatbelt profile, the sandbox profile used with `sandbox-exec`, permits communication only to a specific localhost port, and the proxies listen on that port.